The `policy-drafting` skill, found in the employment-legal plugin of Anthropic's anthropics/claude-for-legal repository, makes a jurisdictional scan its second step. Claude is told to go through each state or country in the footprint, meaning the places where the company has employees, and check whether that jurisdiction has a specific rule on the policy's topic. The step is conditional: if the topic has no jurisdictional variance, as with a dress code, the skill says to skip it.